`client.messages.create` in the Anthropic Python SDK accepts a top-level `cache_control` argument that enables automatic prompt caching. Everything up to and including the last cacheable block is cached, and later requests that share the same prefix reuse it automatically. The example below calls Claude Opus 5.6 and then prints the response's usage as JSON.

```python
client = anthropic.Anthropic()

response = client.messages.create(
    model="claude-opus-5-6",
    max_tokens=1024,
    cache_control={"type": "ephemeral"},
    system="You review short stories and comment on pacing and dialogue.",
    messages=[
        {"role": "user", "content": "What makes a strong opening paragraph?"}
    ],
)
print(response.usage.model_dump_json())
```